**Reference card: error results for `str_replace_based_edit_tool`**

Claude's text editor tool (name `str_replace_based_edit_tool`, type `text_editor_20250728` for Claude 4 and later models) is a client-side tool on the Messages API. Claude requests a file operation in a `tool_use` block, your application runs it, and the outcome goes back in a `tool_result` block. Four failures are common enough that every implementation should have an answer ready.

| Failure | When it happens | Example `content` |
| --- | --- | --- |
| File not found | Claude tries to view or modify a file that doesn't exist | `Error: File not found` |
| Multiple matches | A `str_replace` matches several locations | `Error: Found 3 matches for replacement text. Please provide more context to make a unique match.` |
| No match | A `str_replace` matches no text in the file | `Error: No match found for replacement. Please check your text and try again.` |
| Permission error | Creating, reading or modifying a file is blocked | `Error: Permission denied. Cannot write to file.` |

These strings are examples of appropriate messages. All four rows share one envelope: a message with the `user` role, holding a `tool_result` whose `is_error` field is `true`. Filled in for the missing-file case, it looks like this:

```json
{
  "role": "user",
  "content": [
    {
      "type": "tool_result",
      "tool_use_id": "toolu_01A09q90qw90lq917835lq9",
      "content": "Error: File not found",
      "is_error": true
    }
  ]
}
```

To report any other row, swap in that row's `content` and set `tool_use_id` to the `id` of the `tool_use` block being answered. The permission row covers more than its example wording suggests, since a refused read or a refused file creation belongs there along with a refused write.